`first_id` from the final page of a catch-up run becomes the next cursor for the Compliance API's Activity Feed, the log of organization events. A client walks pages forward using `before_id` and keeps going until a response has `has_more` set to `false`. That response marks the present, and its `first_id` is the value to keep. The feed returns the newest activities first, and when two share a `created_at` value, activity ID settles their order.